**Getting a first look at SDK spans in a .NET Claude app**

For a quick view of what the Anthropic C# SDK traces when it calls the Claude API, send its OpenTelemetry spans to the terminal. Two builder steps do the work: one subscribes to the SDK's spans by name, and the other writes every span out. The name to subscribe to is `com.anthropic.sdk.csharp*`, asterisk included, passed to `AddSource`, and the console output comes from `AddConsoleExporter`.

```csharp
using var tracerProvider = Sdk.CreateTracerProviderBuilder()
    .AddSource("com.anthropic.sdk.csharp*")
    .AddConsoleExporter()
    .Build();
```